**Someone deleted our external storage and it now shows `draining` with `removal_started: true`. Can I reattach it to a Workspace to cancel?**

No. For External Storage in the Claude API (beta, `anthropic-beta: efs-2026-10-01`), the `draining` status means no Workspace has the storage attached, and its `removal_started` boolean turns true once a delete has started removing the storage. That removal can't be undone, and from then on the storage can't be attached to a Workspace. Another delete finishes the removal.

The field defaults to false. While a `draining` storage still has `removal_started` false, a Workspace can attach it again, so check that value before planning a reattachment.